**So once the postmortem is finished, the workshop agent just tells me the file name and keeps the chat short?**

That's correct. The postmortem-report skill in Anthropic's "Ship Your First Managed Agent" workshop (anthropics/cwc-workshops) closes with this instruction: "When it is built, tell the user the file name in one or two sentences. Do not paste the report into the chat." The file in question is `postmortem.pdf`, saved under `/mnt/session/outputs/`. The summary, table of pages, chart, root-cause analysis and action items are read in the PDF rather than in the conversation.